**Q: What do I need in place before rolling out an LLM gateway for Claude Code?**

Three things have to be ready:

1. **A deployed gateway** on your infrastructure. It must serve HTTPS at the exact address you will hand to developers, not at an address that redirects to it, and it must be configured to route Claude model names to your provider.
2. **A provider credential**, which the gateway uses when it forwards requests upstream. This is an API key from the Claude Console for the Anthropic API, or cloud credentials with model access for a cloud provider.
3. **A way to deliver settings files** to developer machines, such as MDM or configuration management.